**Wildcard SAN `*.<tunnel-domain>`**

`*.<tunnel-domain>` is a wildcard DNS name that, placed in the Subject Alternative Name (SAN) of the proxy's server certificate, covers all routes of an MCP tunnel on Claude Platform (research preview). The underlying requirement is a SAN DNS name matching `<route>.<tunnel-domain>`. For a route named `wiki`, either `wiki.<tunnel-domain>` or the wildcard satisfies it. The setup component's generated server certificate uses a wildcard SAN.